`ZOOM_VIDEO_SDK_SECRET` is the environment variable used for JWT (JSON Web Token) signing of the Zoom Video SDK token. In the Video SDK iOS reference of the Zoom plugin, a partner-built Claude plugin in Anthropic's knowledge-work-plugins repository, its required status reads "Yes (server only)". The server therefore needs this value, while the iOS app does not. Its value comes from Zoom Marketplace -> Video SDK app -> App Credentials.